Lists, email generation and reporting each appear in the tool names of a Claude marketplace connector built for prospecting, account planning, sales research, revenue operations and solution engineering. The exact identifiers are `ListReadTool` and `ListWriteTool`, `EmailGenerationTool`, and `ReportingTool`. The connector that offers these four tools within Claude is D&B Hoovers.